Workflow runs and multiagent interactions share the same thread notifications in Claude Managed Agents webhooks (beta). A newly opened thread, whether for a workflow run, a consulted advisor or an extra agent called by the session's agent, sends `session.thread_created`. Waiting for input sends `session.thread_idled`. When a child thread is archived or runs out of retries, the event is `session.thread_terminated`, which the primary thread never sends.